A variance above 10% between two data sources is a warning sign in a peer-comparison spreadsheet. So is a gap in the data left unexplained, and so is a set of figures drawn from inconsistent periods, for example quarterly numbers placed alongside annual ones. These three items make up the data quality red flags in the comps-analysis skill, which Anthropic publishes in its financial-services GitHub repository for building comparable company analyses.